# Decision guide: which Credential kind to select for Amazon Bedrock in Claude Desktop on 3P

The **Bedrock credentials** card in the in-app configuration window of Claude Desktop on 3P labels each authentication approach with a **Credential kind**. The labels differ from the names of the approaches, so match your situation first.

| Your situation | Approach | Credential kind |
| - | - | - |
| Proof of concept for one team | Bearer token | **Static API key** |
| Broad rollout to users without AWS tooling | In-app AWS sign-in | **Interactive sign-in** |
| Developers who already use the AWS CLI | Named profile | **Cloud vendor profile** |
| An authenticating proxy sits in front of Amazon Bedrock | Identity provider sign-in | **Identity provider sign-in (OIDC)** |
| An executable prints the bearer token at runtime | Credential helper | **Helper script** |

The first three kinds all ask for an AWS region, for example `us-west-2`, and all treat **Bedrock base URL** and **Bedrock service tier** as optional. They differ in what else you must gather.

**Static API key** needs only your Amazon Bedrock API key, entered in **AWS bearer token**. Profile and SSO fields stay hidden.

**Interactive sign-in** signs users in through AWS IAM Identity Center and needs four more values: an AWS SSO start URL like `https://d-xxxxxxxxxx.awsapps.com/start`, an AWS SSO region like `us-east-1`, an AWS SSO account ID like `123456789012`, and an AWS SSO role name like `BedrockInference`.

**Cloud vendor profile** needs the AWS profile name, for example `claude-desktop`. Fill in **AWS config directory** only when the files aren't in `~/.aws`. **AWS CLI path** is optional. Each device also needs AWS CLI v2 and the profile defined in its AWS config file.